# Briefing for Reviewers: Zoom Video SDK Token Security

**Subject.** This briefing covers what the partner-built Zoom plugin for Claude (`anthropics/knowledge-work-plugins`) says about securing Zoom Video SDK authentication in its authorization reference.

**Mechanism.** Users who join a video session are authenticated by JWT (JSON Web Token) signatures. The reference states, "Signatures must be generated server-side to protect your SDK Secret." The Secret must not be exposed in client code.

**What a team needs first.** There are two prerequisites. One is a Video SDK Key and Secret from the Zoom Marketplace (marketplace.zoom.us), which requires sign-in. The other is server-side code that generates the signatures.

**Three guidelines to check.** The reference pairs each practice with the thing to avoid:

| Do | Don't |
|---|---|
| Generate signatures server-side | Expose SDK Secret in client code |
| Use short expiry times | Use long-lived tokens |
| Validate user before generating | Generate for unauthenticated users |

**A detail that can look like a mistake.** Code that follows the reference sets `iat`, the token's issued-at timestamp, 2 hours in the past. This is deliberate. Zoom requires that `exp - iat >= 2 hours`, where `exp` is the expiration timestamp. Backdating `iat` by 2 hours lets a token whose `exp` is only 10 seconds after generation meet that requirement, so the 2-hour rule and the guideline on short expiry times can both be followed.

**Further reading.** The reference points to Zoom's auth documentation at https://developers.zoom.us/docs/video-sdk/auth/.